Marketing work that would normally occupy a team for weeks was delivered within days for the launch of a new fitness studio. The output covered website copy, a marketing plan with competitor analysis, social media content and email sequences, and it needed minimal revision. Claude produced the material, and the studio was at a recreation centre in YMCA South Australia's network, as its Claude case study reports.